**Exact prefix matching in Claude API prompt caching**

Prompt caching in the Claude API requires an exact match. The prefix, meaning the request text from the start through the block marked with `cache_control`, is read from the cache only when it is exactly the same as before. If any text in it changes, the API writes a new prefix instead of reading the old one. A customer's name and recent orders at the start of the system prompt therefore block reuse across customers. Such details belong after the marker, next to the question.